`com.anthropic` is the group ID of the two Anthropic Java SDK artifacts used for Claude on Amazon Bedrock's `bedrock-runtime` endpoint: `anthropic-java` and `anthropic-java-bedrock`. Both are restricted to 2.x, the last major version before API version `2026-10-21`. Gradle writes the restriction as `2.+`, and Maven writes it as `[2.0.0,3.0.0)`. Anthropic's model-listing example also needs `software.amazon.awssdk:bedrock` in the build.

```groovy
implementation("com.anthropic:anthropic-java:2.+")
implementation("com.anthropic:anthropic-java-bedrock:2.+")
```